A developer has 25 tools to send to Claude Fable 5.2 and wonders whether all of them can have their schemas enforced. They can't. Marking 20 as strict and leaving the other 5 non-strict fits this cap, while marking a 21st goes over it. The rule is the structured outputs limit called "strict tools per request," whose value is 20 and which counts only tools set to `strict: true`. It holds for Claude models with a version of 5.5 or lower and for Claude Mythos Preview.